**`inference_data_privacy`: the two fields that can name your bucket**

`inference_data_privacy` on a Claude workspace contains two storage fields that can point to a customer-owned bucket under Enterprise Frontier Safeguards (EFS, beta): `safeguards_storage` and `transcripts_storage`. An Admin API detach of an Amazon S3 bucket sets whichever of them name the bucket to type `internal`. Both fit in a single workspace update. This Python SDK value also enables Anthropic Human Review, since Anthropic might refuse a detach that leaves it off:

```python
inference_data_privacy = {
    "safeguards_storage": {"type": "internal"},
    "transcripts_storage": {"type": "internal"},
    "human_review": {"type": "enabled"},
}
```